**Two jobs for `resized_size()` in the Claude Cookbook zoom tool**

`resized_size()`, the reference function that computes the size Claude resizes an image to, appears twice in the Claude Cookbook zoom tool. Before uploading, it sets the size of the image shown to Claude so that zoom coordinates map 1:1. During a zoom, it finds the largest size within the image budget for the crop, giving every element as many 28×28 patches as possible. The first use, in Python:

```python
def prepare_image(image: PILImage.Image) -> PILImage.Image:
    target = resized_size(image.width, image.height)
    if (image.width, image.height) == target:
        return image
    return image.resize(target, PILImage.Resampling.LANCZOS)
```